**Every tool call prompting or failing in an oversized conversation**

A permission prompt or a failure on each tool call was what Claude Code users could run into before version 2.1.288, once a conversation exceeded what the client-side safety classifier could review. The October 2, 2026 release replaced that outcome with compaction of the conversation. The feature that this improvement applied to was auto mode.